A data engineer's agent jobs sometimes run long, and he worries Cloudflare will reclaim the machine mid-task. He also wants to know which part decides when an idle job ends.

The Cloudflare Containers demo in anthropics/claude-quickstarts splits these duties. `SandboxContainer`, in `src/container.ts`, is a Durable Object keyed by session ID that owns one container and its lifetime. It streams the session's status to renew Cloudflare's `sleepAfter`, so Cloudflare does not reclaim the VM while `ant beta:worker run`, the process serving the session's tools, is live.

The idle policy belongs to the `ant` CLI. With `--max-idle 60s`, it exits 60 seconds after a `session.status_idle` event with `stop_reason: end_turn`. Any other event resets that clock.